**Token response fields for a `billing:attribution` connection**

The token response for a `billing:attribution` connection in Claude Platform OAuth (beta) has common fields across the `authorization_code` and `refresh_token` grants. `access_token` is the connection's access token, `token_type` is `Bearer`, and `expires_in` counts seconds up to `3600`. `scope` always reads `workspace:inference`, whatever the app requested. `refresh_token_expires_in` gives the refresh token's remaining seconds and is absent when there's no `refresh_token`. Only the `authorization_code` grant returns `connection_id`, for example `ocon_01HV9Z`.